**Admin setup before connecting a work or school account**

The Microsoft 365 connector in Claude can't be used with a work or school account until admins have prepared it. Trying earlier produces an error saying an administrator must grant app permissions before you can connect. Your organization's Microsoft Entra Global Administrator resolves this by completing consent. Team and Enterprise plans need one more step: the Claude organization owner must also enable Microsoft 365 in organization settings.